**Do I have to request the full view explicitly to read one memory's text by ID?**

You don't. GetMemory in Claude Managed Agents defaults to `view="full"`, so the `content` field, which holds the text of the document, comes back on a plain request:

```http
GET /v1/memory_stores/{memory_store_id}/memories/{memory_id}
anthropic-beta: agent-memory-2026-07-22
```

In the SDK, this operation is the memories `retrieve` method, and the SDK adds the beta header for memory store calls. Here `{memory_id}` is the `mem_...` ID of the memory, and `{memory_store_id}` identifies the store that contains it. The `view` setting matters more on the list endpoints, where `"basic"` or `"full"` controls whether `content` is populated.